A fleet telematics vendor runs its driver-coaching agent through Claude Managed Agents on Amazon Bedrock, while a sister team uses Claude Platform on AWS. Both teams want their Claude setup declared in code, and they wonder whether one tool reaches both.

The Claude Platform Terraform provider (`anthropics/anthropic` on the Terraform Registry) does, with different coverage on each platform. Its full range spans organization resources, such as workspaces and service accounts, and Claude Managed Agents resources, such as agents, environments, vaults, and skills. At the beta launch on December 3, 2026:

- Claude Platform on AWS and Claude Models on Google Cloud (Anthropic managed) supported many of those resources.
- Claude Managed Agents on Amazon Bedrock supported agents, memory stores, and memories.

The Bedrock team can therefore declare its agent and memory stores. The sister team should confirm each resource type it needs, since "many" is not all.